**I've never used it before. How does a conversation with the scientific-problem-selection skill begin?**

It opens with a choice among three entry points. The skill, which belongs to the bio-research plugin in Anthropic's anthropics/knowledge-work-plugins repository, instructs Claude to offer these options:

1. Pitch an idea for a new project, so that the scientist and Claude can work it up together.
2. Share a problem in a current project, so that they can troubleshoot together.
3. Ask a strategic question, so that they can navigate the decision tree together.

The skill gives its own reason for starting this way: the conversational entry "meets scientists where they are and establishes a collaborative tone."